`requires_action` is the stop reason with which a Claude Managed Agents (beta) session pauses when a tool is declared on the agent but no worker or client serves it. A self-hosted sandbox worker responds only to tools that were registered with it, so a declaration alone doesn't get an answer. The pause lasts until something posts the result.